`instagram-organic-vs-paid` is a skill in the Instagram Insights – Automations.app plugin, which the Claude marketplace lists for analyzing professional Instagram accounts. According to the listing, the skill separates organic Instagram performance, meaning unpaid results, from two paid categories: boosted posts and paid Meta Ads reporting. It is among the plugin's nine read-only skills.